Health checks pass, the certificate is valid, and no requests are coming in. A developer at a music streaming company deployed a service to measure how colleagues use Claude at the moment of use, yet prompts typed in claude.ai and Claude Code never reach it.

Deploying the service is only one piece of Inference hooks, the feature that has Anthropic send governed prompts to an organization's AI security server before inference. Configuration also includes allowing Inference hooks for the Claude Enterprise organization, alongside setting up that server.

Configuring requires the `organization:manage` permission in claude.ai, which only the Owner and Primary owner roles hold. The developer asks such a person to allow Inference hooks, set up and test the server, and choose what to check and how failures are handled. Eligibility is worth confirming too: Claude Platform organizations are out of scope, and Amazon Bedrock and Google Cloud don't offer the feature.